**Calling GET /v1/organizations/me from Go**

The endpoint GET /v1/organizations/me has no ID placeholder in its path, and the Go method that wraps it needs nothing beyond a context. What comes back is `(*anthropic.OrganizationInfo, error)`. A developer looking for this call in the Anthropic Go SDK (anthropic-sdk-go) finds it directly on the `Organization` group of the client, under the name `client.Organization.Get`.

```go
// Signature
client.Organization.Get(ctx context.Context) (*anthropic.OrganizationInfo, error)
```